Statuses 503 and 429 are the two temporary errors of `POST /v1/organizations/users/{user_id}/sign_out`, the beta Admin API endpoint that signs a Claude Enterprise member out everywhere. Both call for sending the request again. A 503 reports that a service the request needs is temporarily unavailable: what was already ended stays ended, and a resend ends the rest. A 429 reports that the organization is over the rate limit that Admin API endpoints share, and the `retry-after` header says when to retry. Sign-out has no separate limit.